**Q: I expected to have to write my own file-reading and web search tools for an agent in Claude Managed Agents. Is there anything ready-made?**

Yes, Claude Managed Agents (beta) has a pre-built agent toolset. With it, the agent can write code, read files, search the web and more. You enable it by adding one entry with the type `agent_toolset_20260401` to the agent's `tools` list, as in this Python example:

```python
agent = client.beta.agents.create(
    name="Coding Assistant",
    model="claude-opus-5-6",
    tools=[{"type": "agent_toolset_20260401"}],
)
```

Custom tools are still an option for anything specific to your application. The `tools` field combines pre-built tools, MCP tools and custom tools, so they can sit next to the toolset.